One command that installs a whole bundle of customizations: that was the capability Anthropic added to Claude Code on October 9, 2025. A bundle could hold slash commands, agents, hooks, and servers for the Model Context Protocol (MCP). Every Claude Code user could try the feature from its release, which Anthropic labeled a public beta. Anthropic named these bundles plugins.